Tessera AI, a Claude-powered product on the Claude Marketplace, supports linked billing, which is in beta. The option has one condition: Anthropic must bill the customer's Claude Platform organization directly. A customer that meets it can link the organization in Tessera AI, after which Anthropic bills the customer for the Claude usage that takes place in Tessera AI.